At a university lab, a research software engineer has not updated her coding assistant in a while. She runs Claude Code in the terminal through Google Cloud's Agent Platform and wants to try the experimental option in which Claude groups related tool calls into a single piece of JavaScript. Her question is what to do, and in what order.

The option is called Code Mode, and Anthropic's changelog of November 23, 2026 gives three steps. First, she updates Claude Code to version 2.1.331 or later. Second, she checks the requirements for Code Mode. Third, she launches Claude Code with Code Mode turned on:

```
CLAUDE_CODE_EXPERIMENTAL_CODE_MODE=1 claude
```

The same three steps apply to terminal sessions on Amazon Bedrock, Microsoft Foundry, and Claude Platform on AWS.